Building a full application from natural-language prompts, with database, payment and deployment integrations already built in, is the job of a vibe coding tool made by StackBlitz. The product is called Bolt. Underneath it runs the Claude Agent SDK, the toolkit that helps developers create agents on top of Claude Code, according to Anthropic's customer case study on the company.